Backyard astronomers have asked a stargazing app for a complete observing guide, and its Python developer wants Claude Opus 5.5 to write the whole thing in one answer of up to 300,000 tokens.

That length calls for extended output, a beta feature available only through the Message Batches API. The batch is created through `client.beta`, the header goes in `betas`, and both request types are imported from the beta modules:

```python
import anthropic
from anthropic.types.beta.message_create_params import MessageCreateParamsNonStreaming
from anthropic.types.beta.messages.batch_create_params import Request

client = anthropic.Anthropic()

message_batch = client.beta.messages.batches.create(
    betas=["output-300k-2026-03-24"],
    requests=[
        Request(
            custom_id="long-form-request",
            params=MessageCreateParamsNonStreaming(
                model="claude-opus-5-5",
                max_tokens=300_000,
                messages=[
                    {
                        "role": "user",
                        "content": "Write a comprehensive guide to backyard astronomy.",
                    }
                ],
            ),
        ),
    ],
)
```

Swapping in Claude Opus 5.6 or Claude Sonnet 5.6 would break this request, because those models fail above 128,000 output tokens even with the header. A 300,000-token response can take over an hour.